`helm upgrade` on Kubernetes and `docker compose up` on Docker Compose start the sandboxes in a self-hosted Claude Managed Agents database restore. Start any workers that you stopped before you run either one.

On Kubernetes, from the old archive's top directory, once per environment with its own release name, namespace and values file:

```bash
helm upgrade cma kubernetes/chart --namespace cma -f cma-values.yaml --wait
```

On Docker Compose, in your first terminal:

```bash
docker compose up --build -d
```

Both commands permanently delete the `/workspace` files of sessions created since the backup.